Two kinds of API questions can surface while upgrading an application to a model like Claude Sonnet 5.6 from an earlier Claude version. One asks what has been updated in the Claude API, and the place to review that is the Claude Platform release notes. The other asks how the API is specified in detail, and the document to check for that is the API overview.